A fixed finding in Claude Security stays fixed even if the underlying issue returns. When a later scan detects the same problem again, it normally shows up as a new open finding. The earlier one changes status only if someone reopens it manually or from the project's chat. Claude Security is a beta capability on Enterprise plans that scans repositories and re-checks findings as code changes.